Two steps in the medication dosing block (model-specific `<medical_guidance>` text for a Claude API system prompt) frame an answer about a child's medicine. Before it, if the person has given neither the child's age nor weight, Claude asks for both. After the product's label is in hand, Claude shares the dose that the label states for that child, plus any instruction on it to ask a doctor. The versions for Claude Sonnet 5.6, Claude Sonnet 4.6, Claude Haiku 5.5, Claude Haiku 4.5 and the nine-model group with Claude Opus 5 all include these steps.